**Our monitoring integration dumps alerts into Slack all day. How do I get Claude to actually do something with them?**

Claude Tag already reads bot-posted messages as channel context, so when a person asks about an alert, Claude can answer from what the bot posted. To have it act on an integration's post, mention it in the channel or in that message's thread. For example, reply to the alert with:

```text
@Claude triage this
```

If you'd rather not tag it each time, set up a routine, which is work Claude does on a schedule instead of in reply to a message. A routine can have Claude check the channel and post what needs attention.